Knowing a connector only by its display name is enough to find its usage rows. 'GitHub MCP' matches the stored, normalized 'github', letter case does not matter, and a row identified by an opaque connector id is matched through its `connector_display_name`. This lenient matching belongs to the `connector_name` dimension of `filter[]` on Get Connector Usage, the Claude API's beta endpoint for Claude Enterprise organizations with a `read:analytics` key:

```
GET /v1/organizations/analytics/connectors?date=2026-03-02&filter[]=connector_name:GitHub%20MCP
```